**Swapping in a "close enough" value fails**

A screenplay-coverage service on the Claude API runs claude-fable-5-2 with a task budget. After a refusal, the second model won't accept that budget, so the developer substitutes a different number and hopes the credit still applies.

Substitution is the wrong move under fallback credit on Claude Platform (beta). The options depend on the beta behind the refusal's token. A token from a request with `server-side-fallback-2026-07-01` lets the retry leave out `thinking`, `output_config.effort` or `output_config.task_budget` when the fallback model rejects that value. The field is removed, never replaced with another value.

With any other token, a setting that the fallback model rejects leaves no valid retry, apart from effort and speed, so the service retries without the token. Amazon Bedrock and Claude Models on Google Cloud (Google managed) return a 400 error for `server-side-fallback-2026-07-01`.